**Can one session see a library and the app that uses it?**

Yes. Code spread over separate GitHub repositories can sit side by side in the same sandbox, so a Claude Managed Agents agent can work across a shared library and its consuming application in one session. No second session is needed for the second codebase. When creating the session, describe each repository as its own object with `type` set to `"github_repository"`, and put all of those objects in the `resources` array (`Resources` for C# and Go developers). This GitHub access is a beta feature behind the `managed-agents-2026-04-01` header.